# Troubleshooting the `/btw` overlay in Claude Code

`/btw` asks Claude a side question that isn't added to the conversation history, and the terminal shows the answer in a dismissible overlay.

**I dismissed an answer and want it back.**
Run `/btw` with nothing after it. The overlay returns, open on your most recent exchange.

**Only five earlier questions are listed.**
That is the expected display. The dimmed list above the current answer holds your five newest earlier side questions, and any older ones appear as a count.

**`Shift+Left` and `Shift+Right` do nothing.**
Check your version first, because stepping between answers requires Claude Code v2.1.257 or later. On a supported version, `Shift+Left` goes to older answers and `Shift+Right` comes back toward the current one. Some terminals don't report `Shift` together with arrow keys; use `[` and `]` there. `Tab` and `Shift+Tab` also cycle through the same answers.

**`Left` sent me to agent view.**
When the overlay is open in a background session that you have attached to, `Left` detaches. Nothing is lost: the side question continues to run, and on your next attach the overlay reopens with the question or with its answer. Versions before v2.1.257 didn't detach on `Left` there.

**The answer describes a subagent's work, not the main conversation.**
In v2.1.314 or later, a `/btw` asked while a subagent's transcript is open is answered from that transcript. A later `/btw` from the same transcript sees only the side questions you asked from it.

**A teammate's transcript is open, but the answer ignores it.**
From the transcript of an agent team teammate, Claude answers from the main conversation.